# Choosing a Topic for a Code Map Playground

The code-map template in Anthropic's Playground plugin (repository anthropics/claude-plugins-official) produces an interactive HTML architecture diagram in which users click components to leave comments, and those comments become part of a generated prompt. The template lists seven example topics. The questions below match each one to the kind of system it shows.

**Do you want to see how a codebase fits together?** Choose the codebase architecture explorer, which shows modules, imports and data flow.

**Is the system split into services?** A microservices map shows services, queues, databases and API gateways.

**Is the subject a React front end?** The React component tree covers components, hooks, context and state.

**Are you examining an API's structure?** An API architecture map shows routes, middleware, controllers and models.

**Is it built around agents?** The agent system topic shows prompts, tools, skills and subagents.

**Does data move through stages?** A data pipeline map shows sources, transforms, sinks and scheduling.

**Is the software extended by add-ons?** Plugin/extension architecture shows core, plugins, hooks and events.

Two details help separate similar choices. Hooks appear in both the React component tree and plugin/extension architecture, so decide by their neighbors: context and state point to React, while core, plugins and events point to the extension topic. The codebase architecture explorer lists data flow alongside modules and imports, whereas the data pipeline topic is organized around sources, transforms, sinks and scheduling.